**Do I have to check every single command Claude runs in Cowork? That would defeat the purpose for me.**

No, Claude Cowork doesn't call for validating every command. What you should watch for is unexpected patterns, and two of them mean you should stop the task:

- Claude is touching files or sites that you didn't mention.
- The scope is creeping past what you asked for.

If you asked Claude to tidy one draft and it begins editing other documents, stop it there. Your instinct counts as well: a sense that "something feels off" is a real signal, so pay attention to it. Naming limits in your prompt, such as which files to use, makes this kind of drift easier to notice.